Raj wrote a small hook that reads the claims from each Claude Code session's token to tag his team's logs. After the company's runners moved behind a gateway, it began printing:

```text
decode-token error: this is a proxy session token
```

On a Claude Code self-hosted runner behind the self-hosted Agent Proxy, this message is expected. The session's token works only through the proxy. If nothing depends on the claims, no fix is required.

If a wrapper script or lifecycle hook does need them, Raj registers the runner directly with Anthropic and then starts a new session. That means first reopening direct access to the Anthropic API, then starting the runner with `--no-agent-proxy-session-tokens` or with `SELF_HOSTED_RUNNER_NO_AGENT_PROXY_SESSION_TOKENS` set to `1`. While that access is open, sessions can reach the Anthropic API without the proxy, so he should weigh whether log tags are worth it.